Midway through a long research task, a developer notices that a Claude Managed Agents session has no spend limit and tries to attach one. The API answers with a 400, since a session that started without a budget cannot gain one afterward. Had the budget been set at creation, two updates would be open to the developer: changing the cap or removing the budget. This rule is what makes the session budget create-only.